Custom widgets in Claude for iOS, in beta on the Pro, Max, and Ultra plans, can't be shared, either in the app or on the web. Copying a widget's link doesn't get around this, because the link opens only for the person who owns the widget. Another person who wants one can ask Claude for their own widget.